**When a Claude for Manufacturing skill finds a data problem, does it walk the supervisor through the technical cause?**

The plugin's guidance points the other way. Under the heading "Saying it well," the shared file `absent-is-not-zero.md` in Anthropic's Claude for Manufacturing plugin says the plant person does not need the mechanism behind a data problem. What they need comes down to two things: which numbers to trust, and what to go fix. A skill following this guidance writes its report around those two questions. A supervisor reading a morning report should come away knowing which figures are reliable and what action to take, without a lesson on how the systems were joined.